Saving a session's `/workspace` files from a Kubernetes deployment of self-hosted Claude Managed Agents means running `tar` in the sandbox's `worker` container:

```bash
SANDBOX=<sandbox-name>
kubectl -n cma exec "$SANDBOX" -c worker -- tar -C /workspace -cf - . > "$SANDBOX.tar"
```

To learn the sandbox name, match the session ID to a row in the listing below, using the environment's namespace in place of `cma`. The name comes from `.status.sandbox.name`. On Google Kubernetes Engine, it is the resource's own name and the resource is `sandboxes`; elsewhere you query `sandboxclaims`:

```bash
kubectl -n cma get sandboxclaims -o 'custom-columns=NAME:.metadata.name,SESSION:.metadata.labels.anthropic\.com/session-id,SANDBOX:.status.sandbox.name,CREATED:.metadata.creationTimestamp'
```